**The agent I'm designing has to drag files between folders and work in a native spreadsheet program. Would Claude's browser use tool stretch that far?**

No. That job spans a whole desktop, so it belongs to the computer use tool. The browser use tool (`browser_toolset_20260801` on the Claude API) is meant for tasks that stay inside webpages.

The two tools also perceive things differently. Computer use works through screenshots and coordinates alone. Browser use has screenshots and viewport coordinates too, and it adds the structure of the page: the accessibility tree, elements, forms, and tabs. If a later project of yours lives entirely in a web app, that structural access comes with browser use. For folders and native programs, choose computer use.